For months, the developer of a podcast production assistant has made two separate API calls: one to a large model for an episode plan, then one to a cheaper model that carries it out. The advisor tool folds this into a single Messages API request. A faster executor model does the work and consults a stronger advisor model mid-generation. The tool is in beta and needs the header `advisor-tool-2026-03-01`.

Its entry in `tools` has three required strings. `type` must be `"advisor_20260301"`, `name` must be `"advisor"`, and `model` holds the advisor's model ID. In the Python SDK:

```python
client = anthropic.Anthropic()

response = client.beta.messages.create(
    model="claude-sonnet-5",
    max_tokens=16000,
    betas=["advisor-tool-2026-03-01"],
    tools=[
        {
            "type": "advisor_20260301",
            "name": "advisor",
            "model": "claude-opus-5-6",
        }
    ],
    messages=[{"role": "user", "content": "Plan and script a three-part series on tides."}],
)
```

Three advisor-specific settings are optional: `max_uses`, `max_tokens` and `caching`.